**Where the answer appears after asking Claude about a deal in Slack**

When a salesperson posts a message such as `@Claude what's the state of the Acme renewal? Last activity, open items, and who owns the next step.` in an account or deal channel, both the progress updates and the final result show up in that message's thread. To build the reply, Claude draws on the CRM connected to the channel and on what the team has discussed there. A Slack message of this kind is a Claude Tag deal-state prompt.